A legal-research startup has a whiteboard of speed fixes for its Claude API assistant and no agreed starting point: cache the prompt, switch models, shorten answers, turn thinking off. Sorting them by what each one risks settles the sequence.

Latency levers on the Claude API fall into three kinds. Request and display settings come first: prompt caching, streaming and thinking display. Loop and output changes come second: input tokens, the agent loop and output tokens. Tradeoffs come last: fast mode, effort, model choice, thinking off and limits on the longest task.

That order applies when neither the team's own request nor the workload's profile sets a different one. For this startup, it means caching first, shorter answers next, and the model switch and thinking off afterward. Every kind still goes through the eval, the team's test of answer quality, including the first kind.